Programmatic Tool Calling (PTC) is the Claude API capability in which Claude calls tools through code running in the code execution environment. According to the Claude Cookbook tutorial published November 24, 2025, its gains in token efficiency far outweigh the minimal increase in round trips relative to traditional tool calling, particularly with large, metadata-rich datasets. In the tutorial's expense example on `claude-sonnet-4-6`, PTC used 15,919 tokens against 110,473 for traditional tool calling, a reduction of 85.6%.